**Triage guide: sorting an MCP tunnel ticket in a Claude Enterprise help desk queue**

Tickets about MCP tunnels in Claude Enterprise tend to arrive with little detail. Use the table to place each one in a category before anyone touches the install.

| What the ticket says | Category | What the platform offers |
| --- | --- | --- |
| "I typed the wrong domain during setup." | Wrong stored value | The value that setup stored can be corrected. |
| "Setup saved an ID that isn't ours." | Wrong stored value | An incorrect ID can be corrected as well. |
| "We need to redo setup." | Setup repair | Setup can be run again. |
| "There's a CA here that nothing uses." | Setup repair | An unused CA (certificate authority) can be revoked. |
| "How long does this credential last?" | Limits and credentials | Credentials have defined lifetimes. |
| "How many can we have?" | Limits and credentials | The feature has defined maximums. |
| "What does the network team need from us?" | Network requirements | Requirements cover hostnames, ports, and forward proxy settings. |

Two notes help with borderline tickets.

First, revocation as a repair applies to a CA that is unused. Establish that before you file the ticket under setup repairs.

Second, ask what the tunnel's page in **Organization settings > Tunnels** shows. If the reporter wants a newer release, the ticket is a migration, and the steps depend on what the tunnel runs now. The wrong steps can cut the tunnel off. For example, on release 3.0.0 or later a **Beta token** shouldn't be rotated for an upgrade, because rotation disconnects the tunnel clients that use it.